Cowork in Claude Desktop can be refused at start on a managed machine because of the machine's list of permitted providers. When it runs on the user's machine with a claude.ai sign-in, Cowork is treated as the `"anthropic"` provider, so a list such as `["bedrock"]` shuts it out. The fix is to put `"anthropic"` on the list, and administrators should know that doing so permits direct Anthropic sessions too. The list is the `allowedProviders` managed setting, supported from Claude Code v2.1.285.